A webinar producer who also codes wrote a helper that works in regular meetings but throws errors when he opens it during a webinar. He wonders whether every function is available everywhere.

The Zoom Apps SDK preflight runbook, included in the partner-built Zoom plugin in the anthropics/knowledge-work-plugins repository, says to call Zoom Apps SDK APIs only when they are supported in the current context and capability set. The context is where the app is running, such as `inMeeting` or `inWebinar`, and the capability set comes from the capabilities negotiated when the SDK initializes.

For that reason the runbook says to inspect the initialization and capability negotiation results. In practice, the producer reads what `zoomSdk.config` returns, looking at `config.runningContext` and `config.supportedApis`, and calls an API only if it appears among the supported ones in the webinar context.